An operations coordinator files finished research in a shared drive. He wants to know how many documents to expect at the end of a new-coverage project and what they will be called.

Under the initiating-coverage skill in Anthropic's anthropics/financial-services repository, Task 5 (Report Assembly) delivers exactly one file, the final Word report. Its name follows this pattern:

```
[Company]_Initiation_Report_[Date].docx
```

The skill's instruction reads: "DELIVER ONLY THIS 1 DOCX FILE. NO executive summaries, no "highlights" documents, no extra files." A reader wanting the short version finds it inside the report, where page 1 is the Investment Summary. The research document, Excel model, valuation analysis and chart zip come from Tasks 1-4 as separate earlier deliverables, so the coordinator files only the DOCX for this step.